**`char_location` worked example: 0 to 20 and 20 to 36**

`char_location` citations from the Claude API mark a passage in a plain text document with a 0-indexed start and an exclusive end. For the document "The grass is green. The sky is blue.", the first sentence is cited as "The grass is green. " with its trailing space, from 0 to 20. The second is cited as "The sky is blue." from 20 to 36.

```json
{
  "type": "char_location",
  "cited_text": "The grass is green. ",
  "document_index": 0,
  "document_title": "Example Document",
  "start_char_index": 0,
  "end_char_index": 20
}
```

Character 20 is the "T" that begins sentence two, outside the first range.